**GitHub troubleshooting order for a Claude Tag channel**

The GitHub check sequence for Claude Tag has three steps, used when Claude says in a Slack channel that it has no GitHub access or can't find a repository:

1. **Grant**: confirm the repository is granted to the channel.
2. **Fresh thread**: test in a new thread, because the current one may be stale.
3. **Installation**: confirm the GitHub App installation covers the repository.

Each step matches one of the three causes of the error. Go through them in this order, including when GitHub used to work in the channel and then stopped.